### One method for verdicts and outputs alike

Approving a tool call and handing back a tool's output look like separate jobs, yet a Python client for Claude Managed Agents performs both the same way. It builds a dictionary whose `type` says which reply it is, places that dictionary in a list named `events`, and identifies the session with `session.id`, given positionally or as `session_id=session.id`. The call that takes these arguments sits in the SDK's beta namespace and is `client.beta.sessions.events.send`.

```python
client.beta.sessions.events.send(
    session_id=session.id,
    events=[{
        "type": "user.tool_confirmation",
        "tool_use_id": event.id,
        "result": "deny",
    }],
)
```